**Glossary of Claude Files API Names in the Java SDK**

These entries describe the Files API as reached through `client.files()` with no beta header, available from Java SDK 2.56.0.

**`delete(String fileId)`**: A method on `client.files()` that deletes the single file whose string ID it receives.

**`DocumentBlockParam`**: The type a message uses to refer to an uploaded document, imported as `com.anthropic.models.messages.DocumentBlockParam`.

**`download(String fileId)`**: A method on `client.files()` that downloads one file, selected by ID.

**`expiresInSeconds(...)`**: A method on `FileUploadParams.builder()` that assigns a lifetime while the file is being uploaded. Time is counted from the upload. The argument is a whole number of seconds between 3,600 (1 hour) and 7,776,000 (90 days). Expiry is not a guaranteed-deletion control.

**`FileMetadata`**: The return type of an upload, found at `com.anthropic.models.files.FileMetadata`. Its `id()` method gives the file's ID, and `expiresAt()` gives the expiry.

**`fileSource(...)`**: A method on `DocumentBlockParam.builder()`. Its argument is the ID of a file already uploaded through the Files API, as in `DocumentBlockParam.builder().fileSource(meta.id()).build()`, where `meta` is the `FileMetadata` from the upload.

**`FileUploadParams`**: The argument type of an upload, found at `com.anthropic.models.files.FileUploadParams` and created with a builder.

**`list()`**: A method on `client.files()` that lists files. It differs from `delete`, `download` and `retrieveMetadata`, which each target one file ID.

**`retrieveMetadata(String fileId)`**: A method on `client.files()` that looks up the metadata of one file by its string ID.

**`upload(...)`**: The method on `client.files()` that takes `FileUploadParams` and returns `FileMetadata`.